The `model` object gets no merge treatment in a Claude Managed Agents (beta) agent update. Whatever is sent replaces the stored object as a whole, and fields missing from it are lost. An omitted `inference_geo`, for example, removes the pin that fixed the agent's inference geo. `effort` alone follows a different rule when omitted: the stored level persists if the model `id` stays the same, and it resets to the new model's default if the `id` is different.